A data-migration product has a main Claude agent that hands a table-checking job to a helper agent, then waits. The helper often runs for fifteen minutes. When the main agent resumes, its large schema description gets processed from scratch.

The default prompt cache on the Claude Messages API, which saves a prompt prefix for reuse, lasts 5 minutes, so the entry has expired by then. The 1-hour cache fits prompts likely used less often than every 5 minutes but more often than every hour. An agentic side-agent that takes longer than 5 minutes is one such case; a long chat whose user might not reply within 5 minutes is another. With `claude-opus-5-6`, the developer adds a `ttl` (time to live) to the marker on the schema block:

```json
"cache_control": {
  "type": "ephemeral",
  "ttl": "1h"
}
```

This duration comes at additional cost.